An apply fails for a site reliability engineer who is linking a workspace to her company's own storage bucket. The API refuses the write with "'inference_data_privacy' is not a valid field."

The Anthropic Terraform provider needs a beta value before it can set or read `inference_data_privacy`, the setting on `anthropic_beta_workspace` that attaches external storage. She has to list `efs-2026-10-01` in `betas`, and she can do that on the resource, on the data source, or in the provider block. Without it, writes are refused with that message, and a read simply leaves the block out, which gives no error to notice.

If she adds `efs-2026-10-01` to the resource's `betas` later, that plan shows `inference_data_privacy` as known after apply, and the apply then reads the value.